Legora uses Claude to power its entire legal platform. According to Anthropic's guide "Building effective AI agents," the company achieved 18% higher performance across complex tasks on its proprietary large legal evaluation set. Claude Sonnet's gains are attributed to "consistency over large tasks and documents and accurately following complex instructions." Those qualities enable Legora to build flexible agentic workflows that adapt to different practice areas and client requirements.